Memory stores give agents in Claude Managed Agents (beta) memory that persists across sessions. A store is attached to a session as a `memory_store` session resource. The feature supports preconditions, versions and redaction. On self-hosted sandboxes, where tool execution happens in your own infrastructure, the SDK worker syncs a local copy of the store. Memory store endpoints use the `agent-memory-2026-07-22` beta header, which the SDK sets automatically on `client.beta.memory_stores.*` calls.